Nobody at a small cinema chain could explain the seat-reservation code left behind by a former employee. It had no comments, no introduction for newcomers and nothing that checked whether a change broke it. The new developer wanted Claude to fill those gaps as real files in the project.

The text editor tool on the Claude API, through which Claude views, creates and edits files, covers both needs. For documentation generation, Claude can add docstrings, comments or README files to a code base. For test creation, it can write unit tests based on its analysis of the implementation.

To set this up, the developer lists the tool in a Messages API request with `"type": "text_editor_20250728"` and `"name": "str_replace_based_edit_tool"`, picks a supported model such as `claude-sonnet-5-6`, and asks for a README and tests. The developer's own code runs each `view`, `create`, `str_replace` or `insert` command and returns the result.